One Monday morning, the encryption key that a bakery franchise supplied for a Claude-based order-taking assistant stops working. The assistant's developer serves dozens of other food businesses, most of them on the developer's own storage and key, and needs to judge how far the trouble could spread.

Under Enterprise Frontier Safeguards (EFS) on Claude Platform, the reach depends on who owns the failed piece. A failure of a customer's own key or bucket usually affects only that customer, so the franchise is likely the only one hit. The word "usually" matters: this is the typical outcome, not a guarantee.

Had the developer's own key or bucket failed, every customer whose traffic uses them would be affected. The franchise, for its part, should plan to keep its bucket, its key, and Anthropic's access to both.